**`disconnect()` after a `CLIJSONDecodeError`**

`disconnect()` is the method to call on an open `ClaudeSDKClient` once the Python Claude Agent SDK has raised `CLIJSONDecodeError`, the error for a message longer than `max_buffer_size`. After that error the client receives no more messages, yet Claude Code keeps running and can still make changes. The error doesn't undo earlier work either. Any change a tool already made stays in place, and the tool call whose message was too long may itself have made one.